**When Claude in Slack uses a member's own account**

Work in Slack channels happens under Claude's own service accounts, but there is a situation in Claude Tag where a person's claude.ai account is used instead. Two conditions define it: the member has connected a Claude account, and the message is sent privately between that member and Claude alone. Such a conversation is a one-to-one DM. Members who have no connected Claude account fall outside this rule.